**`await` on a tool inside a `for` loop**

`await query_database({...})` is how Python code in the code execution container calls a tool named `query_database` under programmatic tool calling on the Claude API. Placed in a loop, it processes a batch of items. Claude Opus 5.6 can write code like the following, which parses each result with `json.loads`, totals the revenue and prints only the winner. The feature requires `code_execution_20260120` or later.

```python
regions = ["West", "East", "Central", "North", "South"]
results = {}
for region in regions:
    rows = json.loads(await query_database({"sql": f"<sql for {region}>"}))
    results[region] = sum(row["revenue"] for row in rows)

top_region = max(results.items(), key=lambda item: item[1])
print(f"Top region: {top_region[0]} with ${top_region[1]:,} in revenue")
```